A recruiter at a small agency contacts candidates through a sales outreach tool and has never written a line of code. She has heard that Claude can be linked to that tool, and she assumes she would need a developer to set it up.

The tool is La Growth Machine (LGM), a multichannel sales outreach platform, and its listing in the Claude marketplace says otherwise: "No coding required". The listing gives three steps for the La Growth Machine extension. First, she installs the extension. Second, she enters her La Growth Machine API key. Third, she starts asking Claude about her outreach. The API key is the only thing the listing tells her to supply, and the extension gives Claude direct access to her LGM data, such as campaigns, leads and conversations.